The prefix, in a Claude API cost profile estimated from code, means the system prompt together with the tool schemas. Two questions are asked about it. The first concerns size: how large the system prompt is and how large the schemas are. The second concerns dynamic content: whether the code interpolates changing values, with timestamps and request IDs as typical cases, into either part. Both answers come from the code that builds the requests, and they are structural facts that usage reports do not display.